**Q: I already like my project idea. The scientific-problem-selection workflow in Anthropic's Bio-Research plugin will mostly just help me write it up properly, correct?**

That is not what it promises. Skill 9, the meta-framework that guides users through the complete workflow of Skills 1-8, sets expectations in its preparation phase (Phase 1) with a warning: the process will challenge your assumptions, and you may discover that your initial idea needs major revision. It treats that outcome as the purpose of the exercise, in its words "better to know now than after 2 years." It also states a condition for the whole process: intellectual honesty is required, and the workflow only works if you are rigorous.